A finance student is labeling a table for a class project on Walmart. The company's report is dated February 2026, and she cannot decide whether to call the period the last quarter of 2025 or the first of 2026.

Neither label is right. The `earnings-preview-single` skill, from the partner-built S&P Global plugin in Anthropic's `anthropics/financial-services` repository, uses exactly this case as its example. Walmart's fiscal year ends Jan 31, so a Feb 2026 report covers Q4 FY2026, not Q4 2025 or Q1 2026.

The skill's Fiscal Quarter Rule says never to infer the fiscal quarter from the calendar report date, because many companies have non-standard fiscal years. It takes the period from the name of the earnings call instead: "Walmart Q4 FY2026 Earnings Call" means the quarter is Q4 FY2026.